A warehouse operations manager reads two lines from legal's memo on a logistics software deal and can't tell what either means for her budget: "Liability capped at 12 months fees" and "No termination for convenience." The stakeholder-summary skill, in the commercial-legal plugin of Anthropic's claude-for-legal repository, includes a translation table that gives Claude plain business wording for findings like these.

The liability cap becomes: "If they break something, the most we can recover is a year's worth of what we paid them." The missing termination right becomes: "Once we sign, we're locked in for the full term — we can't just cancel if we stop using it." With that wording she learns both the ceiling on what her company could recover from the vendor and that dropping the tool mid-term won't end the commitment.